Remote sessions, as the Compliance API for Claude Enterprise organizations uses the term, include Cowork sessions that a user starts on claude.ai web or mobile and Claude Tag sessions that begin in Slack. Both kinds run in the cloud, inside environments that Anthropic manages. Claude Tag has one more hosting option: its sessions can also run on a self-hosted runner pool, and the remote session endpoints still return them. A session is a single conversation with Claude.